`stop_reason` `"compaction"` on a background compaction response (beta, Claude API) is the signal to rewrite the front of the history. The application removes exactly the messages that it sent in the compaction request, counting from the start, and inserts the returned message where they were. Every turn appended after the request was sent stays behind that message. With a request that held messages 1 to 5 and a conversation that gained 6 to 8 in the meantime, the result is the compaction block, then messages 6, 7 and 8.